**Reviewing and editing existing keys from the terminal**

*Hey! I look after a few dozen Anthropic API keys and I'm tired of clicking around. Is there an admin endpoint for them, and what's it called in Python and in the CLI?*

The Admin API has an API keys resource at `/v1/organizations/api_keys`, and the operations listed for it are `list` and `update`. The Python SDK accessor is `client.beta.organization.api_keys`, and the `ant` CLI spells it with a hyphen:

```bash
ant beta:organization:api-keys list --limit 10
```

On this list, `--limit` caps the results. When you read the output on API version `2026-10-21`, a key no longer has a top-level `workspace_id`. Use `scope.workspace_id`, which holds the real workspace ID. An all-workspaces key has `scope: {"type": "organization"}` and no `workspace_id`.